The Owner of a travel magazine's Claude Enterprise organization clicks **Add** after pasting a Google Cloud KMS resource name, and ten seconds pass with no result. She wonders whether the page has stalled, and whether last year's data is now covered.

The wait is within the normal range. When a customer-managed encryption key (CMEK), a key from the customer's own cloud account, is added in claude.ai, the check can take up to 30 seconds. It ends with one of two messages:

- **Encryption key configured.** The key was added, and she clicks **Done**.
- **The encryption key couldn't be added.** She finds the cause and retries. A key missing the label `anthropic-org-<ORGANIZATION_UUID>` set to `true` fails verification.

As for coverage, the key protects data written from then on. Adding it also turns off or changes some features, so she should tell users which ones changed.